# Comparing the three federation rule workspace endpoints in the Claude API

The Claude API has three endpoints for working with the workspaces of a federation rule: Add Federation Rule Workspace, List Federation Rule Workspaces and Remove Federation Rule Workspace. All three paths begin with `/v1/organizations/federation_rules/{federation_rule_id}/workspaces`, where `{federation_rule_id}` identifies the rule. They differ in HTTP method and in whether the path also names a workspace.

| Endpoint | Method | Path |
|---|---|---|
| Add Federation Rule Workspace | `POST` | `/v1/organizations/federation_rules/{federation_rule_id}/workspaces` |
| List Federation Rule Workspaces | `GET` | `/v1/organizations/federation_rules/{federation_rule_id}/workspaces` |
| Remove Federation Rule Workspace | `DELETE` | `/v1/organizations/federation_rules/{federation_rule_id}/workspaces/{workspace_id}` |

Adding and listing share an identical path, so the method alone separates them. A `POST` to that path adds a workspace to the rule, while a `GET` to the same path lists the rule's workspaces.

Removal is the only one of the three operations with a second path parameter. Its URL ends in `/{workspace_id}`, which names the workspace to remove, and it is sent with `DELETE`.

Authentication does not vary across the three. The add endpoint requires an OAuth access token with the `org:admin` scope and does not accept Admin API keys. The list endpoint has the same requirement even though it is a `GET` request: it needs an `org:admin` OAuth access token, and an Admin API key is not accepted. The remove endpoint likewise takes only an OAuth access token scoped to `org:admin`, not an Admin API key.